**Someone before me may have switched risk detection off on the self-hosted Managed Agents server I inherited. It's nowhere in the console. Where would that switch live?**

Look in the settings file for `risk_detection.serve`. When its value is `false`, remove the setting from the file and apply the change to the server.

A Docker Compose deployment has a second place to check. Open `.env` and look for a line that sets `CMA_RISK_DETECTION__SERVE`. Delete that line if it's there, and then follow the Docker Compose restart step for the server.

It's also possible that nobody turned anything off. The server might be running a release that doesn't include risk detection, and in that case the fix is to upgrade to a release that does.